A linguistics doctoral student has spent a year coding responses from one Claude model for a dissertation on conversational style. Her committee asks what happens to the study once that model is shut down, and whether Anthropic has said anything about it.

Anthropic acknowledges three downsides of retiring models: users who value specific models must migrate to new versions, researchers lose access for ongoing and comparative studies, and retirement introduces safety- and model welfare-related risks. It has committed to long-term preservation of model weights and other measures to help mitigate these impacts, described in "Commitments on Model Deprecation and Preservation" (anthropic.com/research/deprecation-commitments). It hopes to make past models publicly available again at some point, which is a hope without a date.

Requests to a retired model still fail, so she plans to finish collecting data before the retirement date.